Skipping the URL and headers of a cURL request is possible when you want a quick answer from `claude-opus-5-6` at the prompt. Give the Claude API's command-line tool a model, a token limit and a message, and the Messages API's JSON reply is printed back:

```bash
ant messages create --model claude-opus-5-6 --max-tokens 1000 \
  --message '{role: user, content: "Summarize how tidal energy is captured."}'
```

If you authenticate with an API key and never installed the `ant` CLI, install it first.